**Questions and answers: where Claude's server-side fallback can be used**

*Is the feature generally available?*
No. Server-side fallback, in which the API itself retries a refused request on another model, is in beta. Every request that uses it has to carry the beta `server-side-fallback-2026-07-01`. In the Python SDK the call is `client.beta.messages.create`, with `betas=["server-side-fallback-2026-07-01"]` among its arguments.

*Which platforms offer it?*
Two do, both in beta: the Claude API and Claude Models on Google Cloud (Anthropic managed).

*Which models does it support?*
There are ten:

- Fable: `claude-fable-5-2`, `claude-fable-5-1`, `claude-fable-5`
- Mythos: `claude-mythos-5-2`, `claude-mythos-5-1`
- Opus: `claude-opus-5-6`, `claude-opus-5-5`, `claude-opus-5`
- Sonnet: `claude-sonnet-5-6`, `claude-sonnet-5-5`

*Does it cover Managed Agents?*
It does not. The Messages API is the only place where server-side fallback exists. An app built on Managed Agents handles the refused turn by the approach that Anthropic's Refusals and fallback guidance lays out.

*What if my model or platform isn't among these?*
Use client-side fallback, where the SDK performs the retry. The same option suits a developer who prefers SDK-driven retries even on a supported model and platform. The two can't be stacked on one request, because `fallbacks`, the request field that turns on server-side fallback, conflicts with the client-side fallback middleware.

*My app picks the substitute model from its own rules. Which approach applies?*
Follow Anthropic's guidance on retrying a refused request on another model. That path is meant for cases in which the choice of model depends on application logic.